Writing and reading agent definitions in Claude Managed Agents follows one pattern: writes use `POST`, reads use `GET`, and the presence of an ID in the path decides between the collection and one agent. Defining a new agent, which must happen before any session can start, is `POST /v1/agents`. Seeing which agents exist is `GET /v1/agents`. Fetching one agent, for example to read its current `version`, is `GET /v1/agents/{id}`. Changing an existing agent's prompt or tools is a `POST` to that same path, `/v1/agents/{id}`.